**Testing our new Claude IP allowlist from a café. How will I know it's working, in the browser and from code?**

The two look different. As a person connecting from a disallowed address, you land on a page titled **Your current network can't access this organization**. Code gets a rejection when it calls a covered endpoint. The Messages API, for instance, responds with status 403, the error type `permission_error`, and this message:

```
Your IP address isn't in this organization's allowed range.
```

That response is the Messages API's, so use it for the test. Allow up to 15 minutes after saving for changes to apply. IP allowlisting is in beta, which means this behavior can change.